A data engineer named Olena lets her agent push a slow import script out of the way so the conversation can carry on. She now needs to know what Claude sees at that moment and how her dashboard will learn that the import is done. Her first idea was to check the process list on a timer.

The TypeScript Agent SDK already reports completion. After the `Query` method `backgroundTasks()` (TypeScript SDK v0.2.139 or later) moves a running Bash command or subagent to the background, three things follow. The tool call returns to Claude immediately with a running-in-the-background result. The turn continues instead of waiting. When the task finishes, Claude Code emits an `SDKTaskNotificationMessage`.

```typescript
await q.backgroundTasks(toolUseId);
```

Olena's dashboard can mark the import as finished when that notification message arrives, with no timer involved.